His company has just expanded into a new country and also changed how it drafts contract memos, so a paralegal is working out which setting belongs where. Should both updates go in the same place?

They belong in different places in Anthropic's claude-for-legal plugins. The shared company profile, at `~/.claude/plugins/config/claude-for-legal/company-profile.md`, holds practice setting, company name, industry, what the company sells, size, jurisdictions, regulators, risk appetite and escalation names. The other legal plugins read that file, and the commercial-legal cold-start-interview skill says these questions should not be re-asked if it exists.

Plugin-specific questions stay per plugin. These include playbook positions (the team's negotiating stances), review framework, house style and supervision model. The new country is therefore a jurisdictions change to the shared profile, while the memo format is house style and goes in the commercial-legal plugin's own practice profile.